`claude plugin uninstall` fails in Claude Code when the plugin isn't installed at the scope being targeted, which is `user` unless `--scope` says `project` or `local`. It exits with code `1` and prints a line that names the plugin ID. For example:

```bash
claude plugin uninstall formatter@my-marketplace --scope project
```

If `formatter` has no project-scope installation, the output line starts with `Failed to uninstall plugin "formatter@my-marketplace":`.